`ANTHROPIC_GOOGLE_CLOUD_PROJECT` and `ANTHROPIC_GOOGLE_CLOUD_WORKSPACE_ID` are the environment variables that supply the project and workspace for Claude Models on Google Cloud (Anthropic managed). The SDK client, which is in beta, picks them up, and so does the `ant` CLI.

```bash
export ANTHROPIC_GOOGLE_CLOUD_PROJECT="my-project-id"
export ANTHROPIC_GOOGLE_CLOUD_WORKSPACE_ID="wrkspc_01AbCdEf23GhIj"
```

The first variable holds your Google Cloud project ID. The second holds your workspace ID, which starts with `wrkspc_`.